# Incident review: a validation error with no stated cause in a Python lead importer

**Summary.** A Python service extracted contact names with Claude structured outputs, a Claude API feature that holds Claude's JSON to a supplied schema. It called `client.messages.parse()` on `claude-opus-5-6`. One record crashed the worker with `pydantic.ValidationError`, and the logs did not say why.

**Cause.** In rare cases a response doesn't match its schema, and models later than Claude 5.5 can report this with the stop reason `schema_enforcement_failed`. When the JSON is cut short at that stop reason, `parse()` raises `pydantic.ValidationError`, as does a stream helper with an output format. The error never names the stop reason, so the logs couldn't show it. The team had also assumed that the SDK would try again, but it doesn't retry a request that stops this way.

**A second latent bug.** Had `content` held no `text` block, `parsed_output` would have been `None`, and the worker read it without checking the stop reason.

**Fix.** Catching the error was one option. The team chose `client.messages.create()`, which lets the code inspect the stop reason first:

```python
import json
import anthropic

client = anthropic.Anthropic()

response = client.messages.create(
    model="claude-opus-5-6",
    max_tokens=1024,
    messages=[{"role": "user", "content": "Extract the name: Ana Ruiz asked for a callback."}],
    output_config={
        "format": {
            "type": "json_schema",
            "schema": {
                "type": "object",
                "properties": {"name": {"type": "string"}},
                "required": ["name"],
                "additionalProperties": False,
            },
        }
    },
)

if response.stop_reason == "end_turn":
    texts = [block.text for block in response.content if block.type == "text"]
    print(json.loads(texts[-1])["name"])
else:
    print(f"No usable output: {response.stop_reason}")
```

The worker now parses the last text block only at `end_turn`. Every other stop reason is recorded and treated as no usable output.